Amazon Bedrock is a fully managed service for Amazon Web Services (AWS) customers. It provides two things: secure cloud access to foundation models, and tools for building generative AI applications. Anthropic described the service in those terms on September 28, 2023, when it announced that its model Claude had become generally available there and that every AWS customer could build with it.